A developer builds each analyst's skill list by joining a company-wide list with a finance team list. Both lists contain `variance-report`, and she wonders which version Claude will get in Excel.

Her company deploys Claude for M365 (the Claude Office add-ins) through an LLM gateway, and her service is its bootstrap endpoint, which returns admin-provisioned skills in a `skills` array. When a name repeats, the add-in keeps one skill for it. It uses the last entry with that name and gives it the position of the first.

```json
{"skills": [
  {"name": "variance-report", "url": "https://skills.example.com/company.zip"},
  {"name": "deck-style", "url": "https://skills.example.com/deck.zip"},
  {"name": "variance-report", "url": "https://skills.example.com/finance.zip"}
]}
```

From this response the add-in keeps `variance-report` from `finance.zip` in first position, followed by `deck-style`. Appending the team list after the company list therefore lets the team's version win while it holds the earlier place in the order.